Gerald inherited a manufacturer's Okta setup, where longtime staff log in with short usernames. He is looking at several similar profile fields and can't tell which one Claude should receive.

For Claude Enterprise plans and Console organizations using SCIM provisioning, three Okta attributes matter. `user.login` may hold a plain username such as `testuser1` rather than an email. It is the default SCIM `userName` mapping and is sometimes the NameID. `user.email` is the recommended SAML or OIDC email claim for single sign-on (SSO). `appuser.email` is an app-level override of the user's email, used in custom app-level attribute mapping, so it can differ from the profile value.

A common Okta SSO/SCIM email mismatch has SCIM using `user.login` while SAML sends `user.email`. Claude requires an exact string match. Gerald should switch both sides to `user.email`, verify everyone's email is populated, and check whether app-level mappings override profile values.